# How to send an MCP Registry concern to the right place

Questions about Model Context Protocol server listings go to different destinations depending on what happened and where. Work through these steps.

1. **Identify the registry.** The MCP Registry moderation policy covers only the official registry at `registry.modelcontextprotocol.io`. Subregistries, which are downstream registries such as the GitHub MCP Registry, may run their own moderation policies. When your question concerns content on one of them, contact that subregistry directly.

2. **For a problem with the official registry itself, report it on GitHub.** The MCP Registry is in preview, which means breaking changes or data resets may occur before general availability. Issues you run into belong at https://github.com/modelcontextprotocol/registry/issues.

3. **For a removal you think was wrong, file an appeal.** Open an issue on the repository at https://github.com/modelcontextprotocol/registry. State the server's name and explain why it does not meet the removal criteria. An appeal could read like this, with the placeholder replaced:

   ```text
   Server name: <name of your server>
   Why it does not meet the removal criteria: It is a separate, working
   implementation that does the same thing as another listed server.
   It was submitted once, under one name.
   ```

4. **Argue from the current rules.** The maintainers describe themselves as still learning how best to run the registry, and the moderation policy might change in the future. Check the criteria in force when you write the appeal.